A theater company's volunteer developer wrote a check that flags an error whenever Claude spend lands under "no project", reasoning that every session now carries a label or belongs to a production's project. The check keeps firing.

Its assumption doesn't hold for the Usage and Cost Analytics API. In a report grouped by both project and project tag (beta, header `analytics-usage-cost-2026-08-24`), what the session carries doesn't guarantee a project ID on the row:

- Usage outside a project has no project ID, even if its chat or session has a tag.
- Some usage that had no project assigned when it occurred has no project ID, although its session has a project.

Such rows have no tag value either. They are expected, so the check should count them as an unassigned line instead of raising an error.